# Design note: writing the retention line in an EFS storage inventory

A team that lists its buckets in an inventory needs one accurate line for each workspace on Enterprise Frontier Safeguards (EFS), which is in beta. For Sealed Safety Data, that line is easiest to get right when it's split into three fields. Sealed Safety Data means the prompts, responses, and model reasoning that go to the customer's own bucket encrypted in Anthropic's format.

**Field 1: the starting event.** Enter "request sent." EFS counts the retention period from the time the customer sends the request.

**Field 2: the length.** A workspace on Claude Platform on AWS gets "up to 28 days." A workspace on Claude Models on Google Cloud (Anthropic managed) gets the same entry, because the data stays in the customer's bucket for at most that retention period there too. Claude Platform also uses up to 28 days.

**Field 3: the deleting party.** This field follows the bucket type:

- For a Google Cloud Storage bucket, enter "the bucket's own lifecycle rules."
- For an Amazon S3 bucket on Claude Platform, enter "Anthropic," and add that old versions and some objects stay longer.

The second entry has two conditions, the S3 bucket and Claude Platform, and the inventory should record both beside it.

Keep the write-failure grace period out of these fields. If Anthropic can't write Sealed Safety Data to the bucket, requests keep working for a grace period of up to 24 hours, after which Anthropic might refuse them. That limit concerns failed writes and is a different figure from the retention period.